**New VS Code notices in Claude Code 2.1.333**

Claude Code 2.1.333 added three notices to its VS Code extension. One is a note in the conversation that appears when a fallback model answers. Another is a note on both the diff tab and the permission prompt when Claude writes over a file that the editor can't show. The third is a notice for when an MCP (Model Context Protocol) server asks for input that the panel cannot show, a request that earlier was declined silently.